**A startup check fails on plugins that are still installing**

Yuki's CI job aborts if the session reports any plugin problem at startup. After an upgrade, it begins failing on fresh machines, pointing at plugins that her company's administrators turned on. She adds a retry loop to get past it.

Version 0.3.323 of the Claude Agent SDK for TypeScript changed `init.plugin_errors`, the list of plugin errors her job reads, to also list load errors of plugins that managed settings enable. A check on that list can trip before the background install ends.

Instead of retrying, Yuki can make the session wait for the install:

```
CLAUDE_CODE_SYNC_PLUGIN_INSTALL=1
```

With that set, her check on `init.plugin_errors` no longer races the background install, and it still covers the plugins that managed settings enable.